Guidance that should shape every conversation a user has with Claude belongs in custom instructions, because those apply broadly. A specialized workflow, such as structuring meeting notes in a company format, matters just for certain requests and is better served by something task-specific that stays unloaded until relevant. The Claude feature with that behavior is a skill.